Two partners run a yoga studio. One of them is setting up an automation for the weekly class schedule, and she knows the other will ask whether the effort paid off.

The `build-agent` skill in Anthropic's Small Business plugin plans for that question. Its capture guide gives Claude a checklist of what to learn about a task before building it into a skill, and the last field is Time: how long the task takes by hand. The guide calls this "the ROI number", meaning the return on investment, and says it is worth asking for explicitly. Its reasoning is that a figure like "Two hours every Monday" is what the owner will repeat when someone asks whether this was worth it, so the number is worth keeping. When Claude asks the studio owner how long the schedule takes her, her reply is also her answer for her partner.